Makebox AI School is the name of the connection included in AI School by MakeBox, a learning plugin listed in the Claude marketplace. It connects to school.makebox.ai. On the plugin's page it appears first under the heading "What's included", ahead of components such as lesson-navigator, mentor-requests, project-starter and school-mentor. The connection's name is written with a lowercase b, "Makebox", while the plugin's name uses "MakeBox".